**A resumed job marked "done" too early**

Ingrid's progress board for a TypeScript Agent SDK app sometimes marks a resumed subagent as finished while it is clearly working. A message from the previous run arrived late and overwrote the current state. She considered picking the run identifier apart to find a timestamp, but a string comparison is the supported approach.

`run_id` (Agent SDK v0.3.292 or later) identifies one run of a task. Compared as plain strings, the run IDs of a single task sort in the order the runs started, so one that sorts before the displayed run belongs to an earlier run. Beyond that comparison, the value is opaque. Some messages have no `run_id`, such as the `task_notification` that a resumed session emits to close a task the earlier process started. Those are attributed by `task_id`.

```typescript
function isLate(runId: string | undefined, shownRunId: string): boolean {
  return runId !== undefined && runId < shownRunId;
}
```